**Memo to a finance partner: reading Anthropic's moderation cost estimate for Claude**

You asked why our model choice for screening user posts moves the budget line so much. Anthropic's published estimate for content moderation with Claude shows the effect clearly, so here it is laid out.

The hypothetical customer is a social media platform receiving 1 billion posts a month. Each post runs 100 characters, which totals 100B characters. Claude is billed in tokens, and the estimate assumes one token per 3.5 characters, so the input comes to 28.6B tokens. On the output side, 3% of messages get flagged and each flagged message produces 50 tokens, for 1.5B output tokens. Prices are quoted per MTok, meaning per million tokens.

| Model | Input (28,600 MTok) | Output (1,500 MTok) | Per month |
|---|---|---|---|
| Claude Haiku 5.5 | $0.10/MTok = $2,860 | $0.50/MTok = $750 | $3,610 USD |
| Claude Opus 5 | $5.00/MTok = $143,000 | $25.00/MTok = $37,500 | $180,500 USD |
| Claude Opus 4.8 | $5.00/MTok = $143,000 | $25.00/MTok = $37,500 | $180,500 USD |

The token counts are identical in every row, and only the rates change. Either Opus model works out to 50 times the Claude Haiku 5.5 total. That gap is why the size of the data belongs in any model decision, and why a smaller model such as Claude Haiku 5.5 is an excellent, cost-effective pick when spending is a concern.

Please treat the table as an estimate. It was calculated from Anthropic's batch processing prompt for moderation, and real costs might differ.